**Q: Codegen added a new field to `message_delta` in anthropic-sdk-typescript. What do I need to touch?**

Handle the field for stable and for beta, then update the tripwire. The repository's CLAUDE.md contributor file explains why. The stream accumulators, which build up a message from streamed events, copy the `message_delta` fields by hand, and a field they miss is dropped quietly. Because nothing announces the loss, that hand-written list needs a tripwire test. The file describes a tripwire as something that stops compiling when the spec changes the generated type without the hand-written list, and says `tsc` enforces tripwires through `./scripts/lint`, not the test runner.